A sales assistant connects to each customer's CRM through an OAuth login. Sometimes the connection can no longer be renewed, and the developer only hears about it when a customer writes in to complain.

Claude Managed Agents (beta) has a webhook for this case: `vault_credential.refresh_failed`, one of the vault events. It fires when an `mcp_oauth` credential cannot be refreshed. The causes are an invalid refresh token or an irrecoverable error from the OAuth server.

The developer adds `vault_credential.refresh_failed` to the event types of the webhook endpoint, since an endpoint receives only the events it is subscribed to. The delivery holds just the event `type` and `id`, so the handler fetches the credential with a `GET` call. The app can then match it to a customer and send them a prompt to reconnect the CRM.